**Q: OK, my MCP tool ran and my server has the result. Am I done? Do I just show that to the user?**

One more request to Claude remains. Once your server receives the data from the `CallToolResult`, the Model Context Protocol (MCP) message that carries a tool's execution results, it makes a follow-up request to Claude. The tool results are sent as part of a user message.

That request gives Claude the information it was missing, so it can formulate a complete response to the original question. If the user asked "What repositories do I have?", the GitHub repository data returned by the MCP server goes to Claude in that user message, and Claude uses it to write a full answer about the user's repositories.